**`anthropic-version` under the Anthropic SDKs**

`anthropic-version` is a request header that the Anthropic SDKs, including Go, Java, PHP, Ruby and Rust, send on your behalf. They do the same with your credential. Code that calls the Claude Admin API for customer-owned storage in Enterprise Frontier Safeguards (EFS, beta) therefore sets neither header by hand. The beta header is a separate matter: on workspace requests that set `inference_data_privacy`, you pass `efs-2026-10-01` to the SDK yourself.